**Computer use performance: explicit steps and worked examples**

Computer use results on the Claude API depend in part on how the task is written. Claude models such as Claude Opus 5.5 perform better when a task is well defined and each step has an explicit instruction. A second technique suits repeatable tasks or UI interactions: put example screenshots and tool calls from successful outcomes into the prompt.